**Research synthesis workflow (Agent Skills without code)**

The research synthesis workflow is an example of an Agent Skill checklist, a step list that Claude copies into its response and checks off, applied to an analysis task with no code. It demonstrates that the pattern suits any complex, multistep process. The five steps run from reading the material to verifying citations:

```
Research Progress:
- [ ] Step 1: Read all source documents
- [ ] Step 2: Identify key themes
- [ ] Step 3: Cross-reference claims
- [ ] Step 4: Create structured summary
- [ ] Step 5: Verify citations
```